**Checking Notion authentication**

A sanity check on a Notion integration's authentication can be made by asking the API for the integration's bot user. The notion plugin's notion-api reference in anthropics/claude-tag-plugins recommends `GET /users/me` for that purpose. Other lookups use neighbouring endpoints: a single user comes from `GET /users/{id}`, and the whole workspace's people and bots, paged with `start_cursor` and `page_size`, come from `GET /users`.